# File checkpointing options in the TypeScript Claude Agent SDK

A checkpoint in the Claude Agent SDK is a point in an agent session to which tracked files can be restored. Each prompt that starts a turn is a checkpoint, and the UUID of its user message identifies it. In TypeScript, three options passed to `query()` from `@anthropic-ai/claude-agent-sdk` set up a session of this kind:

```typescript
import { query } from "@anthropic-ai/claude-agent-sdk";

const response = query({
  prompt: "Add doc comments to utils.ts",
  options: {
    enableFileCheckpointing: true,
    permissionMode: "acceptEdits" as const,
    extraArgs: { "replay-user-messages": null }
  }
});

let checkpointId: string | undefined;

for await (const message of response) {
  if (message.type === "user" && message.uuid && !checkpointId) {
    checkpointId = message.uuid;
  }
}
```

Each option has a separate job. `enableFileCheckpointing` turns on the tracking of file changes. `permissionMode: "acceptEdits"` lets the agent's file edits go through without asking for approval, and Python has the same setting as `permission_mode="acceptEdits"`. The `replay-user-messages` extra argument makes user message UUIDs arrive in the response stream. It is required, because without those UUIDs the program has no restore point to hand to `rewindFiles()`. Python writes it as `extra_args={"replay-user-messages": None}`.

The loop shows how the restore point is captured. It iterates the response with `for await` and tests three things: the message is a user message, it has a UUID, and nothing has been stored yet. The `!checkpointId` test means only the first user message's UUID is kept.

Tracking covers the Write, Edit and NotebookEdit tools. A rewind does not undo what a Bash command such as `sed -i` did to a file, unless a tool such as Write or Edit had modified that file in the main conversation.